Step 5.1 of the datapack-builder skill, found in the investment-banking plugin of Anthropic's financial-services repository, sets out data accuracy checks for a finished Excel data pack. Claude is told to validate that every number traces back to where it came from, checking spot samples and citing documents, URLs or servers. All calculations must be formula-based with no hardcoded values, and subtotals and totals must be mathematically correct. Years display without commas (2024, not 2,024), and no cell may show #REF!, #VALUE!, #DIV/0! or #N/A.